Seventeen subjects, Key Stages 1 to 4 and thousands of sequenced curricula and teaching resources: that is the range of England's national curriculum material that Claude can reach after a user connects the Oak National Academy connector. Access is no guarantee of use, however. Oak's listing in the Claude marketplace warns that Claude is able to draw on this content but will not do so every time.